A research director reviewing a draft model for a software company sees sales split by product and by region, with no split by how the goods are sold. He wonders whether something was skipped. The draft followed the initiating-coverage skill in the equity-research plugin of Anthropic's financial-services repository, and the omission can be correct.

Step 2 (Model Revenue) of the skill's Task 2, Financial Modeling, has Claude break revenue down three ways. The first table is revenue by product/category, at 20-30 rows. The second is revenue by geography, at 15-20 rows. The third is revenue by channel, covering routes such as direct sales, e-commerce and retail stores, and it is marked "if applicable." The product and geography views carry no such condition, so the director should expect both, and should expect the channel view only when it applies to the company.